`content_block_start`, `content_block_delta` and `content_block_stop` frame a thinking block (Claude's reasoning) in a Claude API stream. The start event carries an empty block:

```json
{"type":"thinking","thinking":"","signature":""}
```

`content_block_delta` events of type `thinking_delta` follow, then exactly one of type `signature_delta`, which supplies the encrypted full thinking, and `content_block_stop` closes the block. Building the final message with the SDK's helper keeps each block's signature in place.